Wonda is an AI-powered coaching layer built for the digital health company Wondr Health in partnership with Blank Metal, an AI-native engineering firm, across a three-sprint engagement. It is powered by Claude through Amazon Bedrock and extends Wondr's human coaches rather than replacing them. Its first phase reshapes the onboarding experience. When Anthropic's case study on Wondr Health was written, that phase had been built and tested and was heading into a beta rollout.